**Cowork couldn't reach my files on Windows. Which Claude Desktop version fixes it?**

None is needed, because the fix came from Microsoft. The Claude Desktop changelog reported on 2026-09-14 that Microsoft had released a Windows update resolving the issue where Cowork could not reach your files on Windows PCs. Install the latest Windows update and restart the PC. The update that carries the fix depends on your Windows version:

- Windows 11 24H2 and 25H2: KB5129195
- Windows 11 23H2: KB5129242
- Windows 10 21H2 and 22H2: KB5129236

Remember the restart after installing, since it is part of the fix.